**Payment methods accepted for Claude paid plans**

Payment methods for Claude Pro, Max, and Ultra subscriptions depend on where the subscription is purchased. On the web, only credit or debit cards are accepted. For a subscription made through Claude for iOS or Claude for Android, the available payment options are determined by the Apple App Store or Google Play.